**Q: Here's my worry. My TypeScript Agent SDK app registers its own in-process MCP server. Couldn't a server from someone's configuration use a look-alike name and show up as `source: "sdk"` too?**

It can't report that value. In `McpServerProvenance`, the type that describes the MCP server behind a tool, a `source` of `sdk` means an in-process server that your application registered. Only the SDK host application can register such a server. A configured server therefore never reports `sdk`, whatever name it is registered under.

A server from `.mcp.json`, for example, reports `project` even if its name resembles yours. Checking `source === "sdk"` is the way to recognize your own in-process servers, and comparing names is not. The `source` field requires Agent SDK v0.3.274 or later.